**Which agent and version a listed Bedrock session uses**

When Claude Managed Agents sessions on Amazon Bedrock are listed, each entry says just two things about its agent: which agent it is and which version of that agent the session was created from. The first is the string `id`, the agent's unique identifier; the second is `version`, an int32 number. In the beta API, this two-field object is `BetaManagedAgentsBedrockSessionListItemAgent`.

```
id: string
version: number
```